**URLs that the proxy keys reject**

`egressProxyUrl` and `egressProxyPacUrl`, the managed keys that pin a proxy or a PAC (proxy auto-configuration) script in Claude Desktop on 3P 1.44121.1 or later, accept neither a SOCKS URL nor a URL with embedded credentials (`user:password@`). Start the `egressProxyUrl` address with `http://` or `https://` and leave out any user name and password. Otherwise the app ignores the key and follows the OS proxy settings.